Consider a developer who builds a chat feature on the Messages API and also writes a tool that manages the company's workspaces. The chat feature calls Claude, so it uses a Developer API key, the kind of key that also serves Files and Managed Agents. The workspace tool manages the organization through the Admin API, a job for the other kind of Claude Platform key, the Admin API key, which also works with the Compliance API. Reusing the admin key in the chat feature won't work, because it can't call Claude.